A browser-based writing coach is nearly ready to launch, and its developer wants a button that lets visitors log in with the Claude account they already have. His company's only organization is on Claude Platform on AWS, the Anthropic-operated platform accessed through an AWS account, and he can't find where to register the app.

The feature he wants is signing in with Claude, which is in beta. It is not currently available on Claude Platform on AWS. To support it, he creates the app in an organization on the first-party Claude API instead.

A related limit affects his server code. Claude Platform on AWS does not support OAuth authentication, so requests to it must use either SigV4, the AWS request-signing method, or API key authentication. Any backend code that expects to present an OAuth token to the Claude Platform on AWS endpoint needs to switch to one of those two.